Engineers at a company write code with a third-party coding assistant that runs on Claude, and the maker of that tool asks the company to apply for zero data retention or Enterprise Frontier Safeguards (EFS, beta). Because the request came from the vendor, the company applies from the link that the vendor provides. It lands in Anthropic's Verification Portal, where the words "platform" and "partner" mean that vendor. Had the vendor made no such request, the company would follow "Apply for Enterprise Frontier Safeguards" instead.